**The thinking binding controls beta header**

`thinking-binding-controls-2026-08-01` is a Claude API beta header for models with preserved thinking, such as Claude Opus 5.6. It extends both sides of a call. The request gains `thinking.block_binding.prefix_mismatch_behavior`, which takes `"error"` or `"drop_block"` and decides what happens to a thinking block that fails the prefix check (the test that `system`, `tools`, and earlier messages are unchanged). The response gains an array named `input_transformations`. In the Python SDK, the header goes in the `betas` argument of `client.beta.messages.create`:

```python
betas=["thinking-binding-controls-2026-08-01"]
```